**Preventing a half-written reply from hanging open**

A chat window that waits only for the buffered `agent.message` can leave partial text looking active, because in Claude Managed Agents (beta) that event might never come after an error or interruption. Leftover previews will get no more fragments, so the client should close every one. In Python, that means walking the remaining IDs in the preview dict and emptying it. The event that still arrives and triggers this cleanup is `span.model_request_end`.

```python
match event.type:
    case "span.model_request_end":
        for event_id in previews:
            print(f"closing preview for {event_id}")
        previews.clear()
```